The probe file `.git/claude-security-probe.json` is the first thing read by the ci-review skill of the Claude Security plugin for Claude Code. It supplies settings such as `effort` (the scan's effort tier), `change_scan_effort`, `reports`, `branch_scan`, `pull_request.merge_base`, `fixes_only`, `suggest_patches` and `previous_findings`. A `change_scan_effort` of `high` stands for the user typing `--change-scan-effort high`. If the file is not there, the skill stops with one line saying that the command is for the plugin's GitHub Action and that `/claude-security` is the way to scan locally.